**Q: Turning user marketplaces fully off is too blunt for us. Can we pick which ones people may add in Claude Desktop on 3P?**

You can in Claude Desktop on third-party (3P) version 20.24353.0 or later. Rather than setting `userPluginMarketplacesEnabled` to `false`, which stops users from adding or using any marketplace of their own, set `strictKnownMarketplaces` or `blockedMarketplaces` in the Enterprise Admin Console's JSON to choose which plugin marketplaces users can add.

Check for old entries first. Lists that you saved earlier under these keys apply too, so review them before your devices update to 20.24353.0 or later.